The daily check that Anthropic runs, like **Test setup**, sends some requests in which the external ID or the source identity is missing or wrong. For Amazon S3 customer-owned storage under Enterprise Frontier Safeguards (beta), your IAM roles must refuse these requests, so the resulting refusals are expected. One case is different: a role turning down a request that carries your external ID together with a source identity the role accepts. That refusal is unexpected and might mean an AWS organization policy blocks Anthropic.